**Briefing: adding a platform client to the Anthropic C# SDK**

The Anthropic C# SDK has platform clients for Bedrock, Vertex, Foundry, AWS and Google Cloud. Its contributor guide, CLAUDE.md in anthropics/anthropic-sdk-csharp, says these clients share four behaviours and that a new platform client needs all of them:

- They null out the `ApiKey` and `AuthToken` that the base client resolved from the environment, so those first-party credentials never reach a third-party host.
- When rewriting a URL they keep its scheme, host and port (`Uri.Authority`).
- They honour `ClientOptions` for timeout, retries and headers instead of falling back on `HttpClient` defaults.
- They use the header and scheme casing the provider expects.

**What may be translated.** An adaptation handler may put `model` into the URL and place `anthropic_version` and `anthropic_beta` in the body. That is protocol mapping. Hoisting, merging, reordering or dropping parts of the caller's request is rewriting, which the guide rules out, since an actionable 400 from the API serves the caller better than silently different semantics.

**Model names.** Bedrock, Vertex and Foundry spellings and custom deployment names do not match model-name lists or prefixes, and such lists go stale on the next launch. Capabilities therefore should not be inferred from a model ID: use an explicit option or send the request. The accepted precedents are the exact-match tables copied verbatim from the other SDKs, for the thinking-enabled deprecation warning and the non-streaming token limits.

**Headers.** Both `anthropic-beta` and the helper-telemetry header hold comma-joined sets. Append and de-duplicate, for which `Anthropic.Core` already has a merge helper, and do not overwrite a value or emit a second header line. Keep one `User-Agent`. A helper or adapter that emits a feature needing a beta flag adds that flag automatically, merged with the caller's `Betas`.